**We built our Claude integration on the tryAGI community client for C# and aren't ready to switch. Can we just keep updating the `Anthropic` package like before?**

Updating under that name will eventually give you a different library. From version 10 onward, the NuGet package `Anthropic` is the official Anthropic SDK for C#, whereas the tryAGI community-built SDK occupied that name only in versions 3.X and below. To continue with the client you already use, update your project's package reference from `Anthropic` to `tryAGI.Anthropic`, which is where the community SDK has moved. Keep or add the `Anthropic` reference at version 10 or later only when you intend to call the Claude API through the official SDK.